**Q: I'd love to have Claude Code look at my pull requests without me pasting diffs in. How do I hook it up to GitHub?**

Add GitHub's remote MCP (Model Context Protocol) server, which authenticates with a personal access token sent as a header. In your GitHub token settings, generate a fine-grained token with access to the repositories Claude should work with. Then run this, substituting your token for `YOUR_GITHUB_PAT`:

```bash
claude mcp add --transport http github https://api.githubcopilot.com/mcp/ \
  --header "Authorization: Bearer YOUR_GITHUB_PAT"
```

The command does not validate the token, so run `/mcp` and look for a checkmark on the server's row. After that, try requests like "Review PR #456 and suggest improvements", "Create a new issue for the bug we just found", or "Show me all open PRs assigned to me".